Once a Go work poller has claimed an item through `poller.Next()`, a webhook-driven self-hosted Claude Managed Agents worker has to service it. Four of the five values needed come from the item: `item.ID` fills `WorkID`, `item.EnvironmentID` fills `EnvironmentID`, `item.Data.ID` fills `SessionID`, and `item.Secret` fills `WorkSecret`. The fifth, `EnvironmentKey`, is the environment's key. Put all five in `environments.HandleItemOptions` and pass that struct, after `ctx`, to `worker.HandleItem`. The loop runs in a goroutine off `context.Background()`.